**Can the Compliance API bring back a file after our retention window passed, or after we deleted it through the API by mistake?**

No in both cases. Anthropic's Compliance API cannot return content that your organization's retention policy has removed. It also cannot return content that was hard-deleted through the Compliance API, meaning removed by a call to one of its `DELETE` endpoints. A hard delete is permanent, with no recovery window afterward.

The only protection is timing. If you need chat or file content for longer than your retention policy keeps it, export it before the window expires. If one of your workflows might issue a hard delete, have it retrieve and archive the target content first.